**Before I show my boss a cost-per-conversation number for our Claude API support bot, is there a quick reality check? I measured one typical exchange and priced it.**

Compare it with your monthly bill, if you know the figure. Scale your estimated cost per task up by the month's task count and see whether it lands near what you paid. When the two diverge, the usual cause is conversation history. An estimate built from a single turn misses how the history grows as a conversation runs over multiple turns, so it tends to misstate what a whole conversation costs on the Claude API. Rework the estimate per completed task, across all of its turns, and keep labeling the result an estimate until measured usage backs it.